Sam stored bare vectors in Pinecone and kept a side spreadsheet mapping row numbers to product text, so he could find the words to hand to Claude. The Claude Cookbook's February 2024 Python notebook "Retrieval-augmented generation using Pinecone" keeps the original text beside each vector as metadata. For every batch, it zips together unique IDs, embeddings and metadata dictionaries, then upserts the result into the index.

```python
embeds = [record for record in res.embeddings]
ids_batch = [f"description_{idx}" for idx in range(i, i_end)]
metadata_batch = [{"description": description} for description in descriptions_batch]

to_upsert = list(zip(ids_batch, embeds, metadata_batch, strict=False))
index.upsert(vectors=to_upsert)
```

In this code, `res` is the Voyage AI `voyage-2` embedding result for `descriptions_batch`, `i` and `i_end` mark the batch's start and end positions, and `index` is the connected Pinecone index. Each record gets an ID such as `description_1771`, and its `description` field holds the text Sam had been tracking separately.